After deciding that one third-party Claude Code plugin catalog on GitHub is off limits, a school district's systems administrator wonders whether someone could still add it by typing its clone address instead of its short name.

`blockedMarketplaces` is Claude Code's blocklist of marketplace sources, the objects that say where a `marketplace.json` comes from. A `github` entry blocks the same `repo`, `ref`, and `path`, and it also blocks a `git` URL to the same repository:

```json
{
  "source": "github",
  "repo": "example-owner/unwanted-plugins"
}
```

A `git` entry blocks the same URL, `ref`, and `path`, plus other spellings of the same github.com repository. The simpler types match directly: a `url` entry blocks the same URL, and `file` and `directory` entries block the same path.